**`disableConfigDeprecationWarnings` and the Auto mode checks warning**

`disableConfigDeprecationWarnings`, set to `true`, hides a Claude Desktop warning about server-side Auto mode checks, but only until 24 hours before Claude Code's built-in safety check ends on February 16, 2027. From January 6, 2027, Claude Desktop 19.9903.1 or later shows users that warning where `inferenceGatewayAutoModeServerChecks` is `false` and Auto mode is allowed. To clear it rather than hide it, remove that key once the Auto mode check test passes on your LLM gateway, or turn off **Allow Auto mode**.